The Rootly MCP server, listed in the Claude marketplace as the Rootly connector for the Rootly incident management platform, shows four tools with "escalation" in their names:

```
create_escalation_policy
create_escalation_level
create_escalation_level_paths
create_escalation_path
```

Its tool list also contains `check_responder_availability` and `collect_incidents`. Two of the escalation names are easy to confuse: `create_escalation_level_paths` ends in the plural "paths," while `create_escalation_path` is singular and has no "level" in it.